# The Error Hierarchy of the Anthropic SDK for TypeScript

The Anthropic SDK for TypeScript (`@anthropic-ai/sdk`) sorts failures into two families, and the CLAUDE.md file in the anthropic-sdk-typescript repository says which family a given failure belongs to.

The first family is the SDK's own. When a failure arises from logic specific to the SDK or to the API, the code throws `AnthropicError` or one of its subclasses, which lets a caller catch the SDK's failures in a single place. Failures reported by the API are `APIError` or a subclass of it. An error event that arrives inside a stream throws a plain `APIError` that carries no status.

Below `APIError` there are up to two more levels. Each class tied to an HTTP status is defined in `src/core/error.ts`. Where the spec declares error codes, a class for an individual code extends the class for its status, and it is placed in the resource file that holds its details type.

`APIError` exposes a member for each property that every error body shares, and a member is `null` when the body lacks that property. With error codes, the class also has `errorCode` and `details`. A class for a specific code narrows those two members.

The second family is standard JavaScript. A failed check uses `TypeError`, or `RangeError` when a value is out of range, wherever any JavaScript library would do so. `buildHeaders` follows this rule for a header name that isn't a string, and the rule also covers options that can't be combined. CLAUDE.md advises against a bare `Error`, since a caller has no way to distinguish it from anything else.